**Design note: delivering application state to a Claude API agent**

Our agent application receives mode switches, updated context and runtime state while a conversation is under way. This note records how those operator instructions reach the model.

**Channel.** We append `{"role": "system", "content": "..."}` to `messages[]`, the form known as a mid-conversation system message. The alternative is operator text wrapped in a `<system-reminder>` block inside a user turn. Prompt caching treats the two alike. We prefer the system role because it is the non-spoofable operator channel and so is safe against prompt injection, while text in user or tool content is forgeable by whatever can write to user-visible input.

**Capability check.** The request builder looks at the model ID and the platform and picks the channel before sending. It does not try a system message and wait for an error. Where the feature is unsupported, the builder falls back to a user-turn `<system-reminder>` block. For Claude Sonnet 5, which lacks the feature, it uses top-level `system`.

**Rule for Claude Opus 5.6.** A system message that comes after tool results might be ignored by this model unless it identifies its origin. The builder therefore opens such text with a line that does so:

```json
{"role": "system", "content": "This app received the following while you were working. <application text>"}
```

**Rule for Claude Sonnet 5.6.** If the latest question wants nothing but a calculation's result, as in "Number only", a system message directly behind it can cause this model to skip its thinking and return a wrong answer. In that case the builder writes the instruction into the user message and places it before the question.